# Five misconceptions about MCP tunnels with more than one install (Claude Enterprise)

**"A tunnel lives on one machine."** It doesn't have to. A single Claude Enterprise MCP tunnel can be served by several clusters or hosts, and each of them runs an install, meaning its own deployment of the tunnel stack. Teams do this to stay available when one cluster or host stops, or to relocate the tunnel by adding an install before removing the old one.

**"Each install can carry its own subset of routes."** A request may land on any connected tunnel client, so it may arrive at any install. Every install needs the same routes.

**"A session stays with the install that started it."** Later requests in a session can come through a different install, and each MCP server behind the tunnel must accept them.

**"All Docker Compose hosts renew their own certificate."** When setup issues the server certificate, renewal happens on the first host alone (the host that was set up first), about every 60 days. Added hosts hold copies, and requests fail when a copy expires, so set an alert on the certificate expiry date of each host. The exception is a certificate that you issue yourself, which you renew on each host.

**"An older claude.ai tunnel can go straight to the steps for adding an install."** Check its page first. A **Beta** badge, a **Beta token**, or the absence of a **Connect tokens** section identifies a research preview tunnel. For such a tunnel, read "Upgrading from research preview" before you spread it across clusters or hosts.